Legal project management, without ties to any one practice area, is the subject of the single registry that Anthropic's legal-builder-hub plugin (anthropics/claude-for-legal) watches out of the box. A user who wants further sources of community skills adds them through `/legal-builder-hub:registry-browser`. The default registry is named lpm-skills and is located at github.com/legalopsconsulting/lpm-skills.